**`thinking` blocks are optional within a Claude tool loop**

A `thinking` block is the content block in a Claude API response that carries the model's reasoning. Inside a tool loop, the sequence of tool calls and tool results that makes up one assistant turn, such a block may come before a tool call or after a tool result. With adaptive thinking, either one can be missing. Every model that has adaptive thinking determines the need for thinking again on each request, so a block in one response doesn't promise a block in the next.